A member of a Claude Team or Enterprise organization who searches the Claude mobile apps for the in-house address to use for seat or access questions won't find it there, even after a Primary Owner or Owner has set one. The mobile apps don't display the internal help contact, so its absence on a phone doesn't mean the setting failed to save.